**Q: I've got a monster chat in the standalone Claude Science app that I was halfway through. After moving it into Claude, is it just a read-only archive?**

No. A chat moved from the Claude Science app into Claude can be picked up where you stopped. The exception is an organization that uses Claude Science in Cowork only, where moved chats can't be continued.

Length changes how it looks. A very long chat displays its first messages and its newest ones, and the complete text is stored as a file in the project. If a chat can't be added as a chat at all, you still get its content, delivered as a text file inside the project it belonged to.